Jumping to a definition, finding references, completing code and getting diagnostics in real time are among the features available for `.swift` files in Claude Code once Apple's SourceKit-LSP language server is connected. The plugin that makes this connection and enables those features, listed in the Claude plugin marketplace, is Swift LSP.